Which datasheets did that helper actually receive? An electronics distributor extracts voltage ratings from component PDFs with a team of agents, and one helper returned values for capacitors when the developer expected regulators. His guess was to infer the assignment from the output files.

Claude Managed Agents (beta) keeps the assignment itself. When an agent's dynamic workflow runs, each helper works in a thread, which is an event stream with its own isolated context. The first input that the workflow handed to a thread is an `agent.thread_message_received` event, found on that thread's own stream. The developer opens the stream of the capacitor helper's thread and reads that event.

No paid turn is needed for this. The event shows what one thread was first told, while the full workflow text is available only by asking the agent after the work is done.